Searching only when needed is something a developer can ask of Claude in plain instructions when `tool_choice` is `auto` and the tool call is optional. Known answers should come from existing knowledge, queries that Claude cannot confidently answer should trigger a search, and so should questions about events that seem not to have happened yet. The current date is supplied too, through `date.today().strftime("%B %d %Y")`. In the Claude Cookbook "Tool choice" notebook, these rules form the Python system prompt sent to Claude Haiku 5.5:

```python
from datetime import date

system_prompt = f"""
Answer as many questions as you can using your existing knowledge.
Only search the web for queries that you can not confidently answer.
Today's date is {date.today().strftime("%B %d %Y")}
If you think a user's question involves something in the future that hasn't happened yet, use the search tool.
"""
```